Your team sent its findings, the investigation closed, and yet the file in the Case bucket names no reason for the close. Anthropic may well have your response in that situation, because the file can lack a reason either way. In Enterprise Frontier Safeguards (beta), this state appears as a `null` in the `status.reason` field of the Safety Case file, the JSON that Anthropic wrote to request the investigation. Uploading the response file again won't help, as Anthropic ignores response files written after a close.